**Q: What should an AI governance framework contain, and does it matter when you start on it?**

Anthropic's Enterprise AI Transformation Guide for Life Sciences names four key components: access controls, usage guidelines, quality standards and compliance protocols. In the guide's view, a good framework enables innovation while managing risk, using policies that balance protection with productivity. Governance is what puts regulatory compliance frameworks into practice once they are in place. Timing matters too, according to the guide, which argues that the earlier an organization prioritizes governance, the more durable its AI program will be.